Thinking titles, thinking summaries and progress updates serve different display needs on Claude Platform. Titles, a beta Messages API feature that needs the `thinking-display-titles-2026-12-01` header and a streamed request, are short status lines about Claude's current work. A summary of the thinking is the choice for showing the reasoning. Progress updates are the choice for showing only the notes between tool calls. Titles take the summary's place in each thinking block, so one request gets titles or summaries and never both.